"Pilot, then widen" is an approach to surface access in Claude Enterprise in which the admin grants surfaces (the places members use Claude, such as Claude chat or Claude Code) to a pilot group alone and expands from there. It is chosen when the rollout objective calls for testing Claude with one team before giving members access. Lessons from the pilot shape the broad rollout, and the remaining groups wait until the objective says to widen.